**Reading a Zoom Contact Center Granular Scope**

The Zoom plugin, a partner-built Claude plugin in Anthropic's knowledge-work-plugins GitHub repository, includes a granular OAuth scopes reference drawn from developers.zoom.us. A scope is a permission string that an OAuth app holds, and the reference pairs each Zoom Contact Center API endpoint with the scope or scopes listed for it. Most Contact Center scopes follow one pattern:

```
contact_center:<action>:<resource>:admin
```

Across the Recordings, Regions, Reports, Roles, Routing Profiles, SMS and Skills groups, the action is read, write, update or delete.

The smallest group shows the pattern most clearly. SMS has one endpoint, Send an SMS, and its scope is `contact_center:write:sms:admin`. The action is write and the resource is `sms`.

Routing Profiles uses all four actions on two resources. Consumer routing profiles take `consumer_routing_profile` and agent routing profiles take `agent_routing_profile`, each with read, write, update and delete `:admin` variants. Getting one profile and listing profiles share a read scope, so `contact_center:read:agent_routing_profile:admin` appears for both Get an agent routing profile and List agent routing profiles.

Regions departs from this in two ways. Listing has a resource name of its own, and the update action has an irregular spelling:

```
List regions      contact_center:read:list_regions:admin
Get a region      contact_center:read:region:admin
Create a region   contact_center:write:region:admin
Delete a region   contact_center:delete:region:admin
Update a region   contact_center:udpate:region:admin
```

The last line is reproduced as the plugin's reference prints it, with `udpate` rather than `update`. It is the only scope in these seven groups whose action is spelled that way.